# Decision guide: how many sessions' worth of resources does a Claude Code runner need?

In a Claude Code self-hosted environment (public beta, Team and Enterprise plans), a runner is the process on your infrastructure that runs cloud sessions. Its `--capacity` flag sets the most sessions it runs at once. The flag does not split CPU or memory among them: every session on a runner draws on the same container resources. So the sizing depends on your layout, and each case starts from one session's values.

| Layout | What to size | How |
| :- | :- | :- |
| One session per runner | Each container | One session's CPU and memory |
| `--capacity` above one | Each container | One session's values times the capacity |
| Several runner containers on one host | The host | Based on the sum of all capacities |

**Choose the first row** for `--capacity 1`, which the hardening guidance recommends, and for on-demand runners. An on-demand runner takes its values from the workload that the `spawn-runner` hook submits, such as a Kubernetes Job's pod template.

**Choose the second row** when one container serves several sessions. Up to the full capacity can run in it at the same time, and idle sessions count. Anthropic's Kubernetes and Docker Compose recipes use `--capacity 4` and set no CPU or memory limits, so add limits that match the capacity you run.

**Add the third row** whenever containers share a host, since a runner counts only its own sessions against `--capacity`. For memory, multiply one session's memory by the summed capacities and add what the host's own processes use. For CPU, multiply one session's CPU request by the sum, or its CPU limit if every session should be able to burst at once.